**The prerequisite check for a Claude Enterprise deployment**

The prerequisite check for Claude Enterprise covers six items: at least two directly assigned Owners, an identity provider connection with single sign-on enforced, the provisioning app, a verified domain with claiming on, a group naming convention, and an identified billing owner. For each one, the team records its current status and who at the company owns getting it done. Any hard block that isn't in place, and any item with no owner, must be resolved before the team begins deciding settings.